Three weekends are blocked out on the calendar of a solar-installation company, one for each step its engineer expects to take while bringing the site-survey agent's server up to date. The plan assumes that versions have to be installed in order.

Self-hosted Claude Managed Agents doesn't work that way. A deployment on any release earlier than 0.20.0, the current one, moves straight to 0.20.0, and the releases in between never have to be installed. This holds for Kubernetes and for Docker Compose alike, so the three weekends can shrink to a single maintenance window.

The engineer still needs to know the starting point, because it decides which release-specific changes apply. That number appears in the name of the archive that the deployment was installed from, so finding that `.tar.gz` file answers the question.